# Code Review: A Script That Provisions a Claude API Service Account

A pull request proposed this call to the Claude API's beta Create Service Account endpoint, which adds a named non-human identity to the organization:

```bash
curl https://api.anthropic.com/v1/organizations/service_accounts \
    -H 'Content-Type: application/json' \
    -H "Authorization: Bearer $ANTHROPIC_API_KEY" \
    -d '{
          "name": "CI_Deploy_Bot",
          "description": "Deploys builds from CI",
          "organization_role": "member"
        }'
```

**On `name` (blocking).** The field is a slug limited to lowercase letters, digits and hyphens, 1 to 255 characters long. Capitals and underscores fall outside that set. If the script runs twice with the same name, the second run gets HTTP 409, because names are unique per organization.

**On `organization_role` (blocking).** The value `"member"` is invalid. The choices are `"admin"` and `"developer"`, and omitting the field gives `developer`.

**On `description` (fine).** It is optional free text, may be null, and is capped at 2000 characters.

**On headers (fine).** Leaving out `anthropic-version` is allowed, since that string header is optional, as is the `anthropic-beta` array of AnthropicBeta values.

**On the bearer value (please confirm).** `$ANTHROPIC_API_KEY` must contain an OAuth access token with the `org:admin` scope. An Admin API key is not accepted here.

The reviewer suggested starting from the minimal form, which sends only the one required parameter:

```bash
curl https://api.anthropic.com/v1/organizations/service_accounts \
    -H 'Content-Type: application/json' \
    -H 'anthropic-version: 2026-10-21' \
    -H "Authorization: Bearer $ANTHROPIC_API_KEY" \
    -d '{
          "name": "ci-deploy-bot"
        }'
```

The `description` line from the original body can be added back unchanged.